The deployment template for a ferry-timetable assistant has a field that accepts only strings starting with `arn:`. Its developer has been calling Claude Opus 5.6 on Amazon Bedrock as `global.anthropic.claude-opus-5-6` and was about to loosen the template's validation.

The template can stay as it is. On the `bedrock-runtime` endpoint, an inference profile (a routing prefix joined to a base model ID) can be named by its short ID or by its full ARN, which follows this pattern:

```text
arn:aws:bedrock:{region}:{account-id}:inference-profile/{inference-profile-id}
```

With `us-west-2` as the region, the value becomes `arn:aws:bedrock:us-west-2:{account-id}:inference-profile/global.anthropic.claude-opus-5-6`, with the real account ID filled in.

Bedrock's own error text names both forms. In most regions, a request carrying a base model ID with no prefix returns HTTP 400 and advises a retry with "the ID or ARN of an inference profile that contains this model."